**New major Anthropic SDK and CLI versions send API version `2026-10-21`**

The new major releases, such as Python `anthropic` 2.0.0, TypeScript `@anthropic-ai/sdk` 1.0.0 and `ant` CLI 2.0.0, send `anthropic-version: 2026-10-21`, and their Amazon Bedrock and Google Cloud clients do the same. Earlier releases sent `2023-06-01` on every request. The removed parameters and old field names have also left the SDK types and the CLI's flags and output. On Amazon Bedrock, `2026-10-21` is available only for Claude 4.7 and later models, so calls to models numbered 4.6 or lower stay on the SDK version used today.